"It writes reminder texts fine, but so did the last model," reports a developer at an appointment scheduling vendor after a week-long trial of Claude Fable 5. The trial consisted of reminder messages and date formatting. Meanwhile, a double-booking problem across multi-location clinics has sat unsolved for a year.

The trial was aimed at the wrong end of the range. Claude Fable 5 does perform reliably on straightforward tasks, but testing it only on simpler workloads tends to undersell its capabilities. The teams seeing the best outcomes apply it to their hardest unsolved problems, since it takes on work that was too complex, long-running, or ambiguous for prior models.

A more informative evaluation keeps the reminder texts as a baseline and adds the double-booking problem, along with any other task that earlier models could not finish.